**Q: Which response field confirms fast mode was really used? And can I trust it at the end of a stream after a fallback?**

A: The field is `usage.speed` in the Claude API response, and it tells you which speed ran. Streaming is the exception. In a stream, `usage.speed` keeps the value from the first event, so reading it at the end gives you nothing newer. Suppose a streamed request starts in fast mode, is refused, and a fallback model takes over later: `usage.speed` still carries the value from the first event. No other field fills the gap, because the speed of a fallback model that takes over later in a stream isn't shown anywhere in the response.